At Omar's company, Claude Code traffic passes through a gateway that a separate infrastructure team runs. When auto mode misbehaves, he cannot tell whether the problem is his own setup or something upstream, so he has been posting screenshots in three chat channels and hoping that the right person answers.

An up-to-date Claude Code gives him a better starting point. Auto mode depends on a safety check of Claude's actions. Version 2.1.337, released on December 4, 2026, improved auto mode on gateways, cloud providers and self-hosted runners: when the safety check is refused or may be blocked, Claude or the session's error says so and also says who can fix it.

Omar runs `claude --version` to verify that he has 2.1.337 or later. The next time the check fails, he reads Claude's reply or the session's error and contacts the party named there.